Writing the methods paragraph of his thesis, a student wants to state how many of his generated binders "passed" on the computer, using a definition that readers will recognise.

The RFdiffusion paper (Watson et al., Nature 2023) supplies one, and the thresholds reference of Anthropic's binder-gauntlet skill lists it. In-silico success for a binder design means meeting three conditions:

- monomer pLDDT, the predictor's confidence in the binder alone, above 80;
- interaction pAE, the predicted aligned error across the interface, below 10;
- monomer RMSD, the deviation of the predicted binder from the design model, below 1 Å.

A design with pLDDT 85 and interaction pAE 8 but a monomer RMSD of 1.4 Å does not count. The student should cite Watson et al. and bear in mind that the < 10 mark is calibrated for AlphaFold2 with initial guess.